`managedSourcesBehavior: "merge"` in Claude Code (v2.1.242 or later) combines an organization's managed settings sources, but it does not pool restriction allowlists. Each of these is taken whole from the highest source that sets it, with no entries added from lower sources. The complete set is `availableModels`, `allowedMcpServers`, `allowedProviders`, `strictKnownMarketplaces`, `allowedChannelPlugins` and the `fallbackModel` chain. `allowedProviders`, which limits the API providers a machine may use, has one more step: after this rule, the machine's own list still limits the result.